**Writing a script that converts async tool calls to ordinary ones. What edge cases come up when I strip out late results?**

Two come up in Claude Messages API conversations. A late result is a `tool_result` that follows an earlier result of the same call, and each converted call's late results must be removed from `messages`.

First, a `user` message may have held nothing but late results. If removing them leaves it empty, drop the whole message. Second, check the tail of the conversation afterward. If `messages` now end with a response from Claude, add a `user` message after it.

Run this step after you have ended the call and replaced its first result with one final result. On a message thread, edit your own copy and replay it in a new create request.